**I'm new to TRES Finance. Is a "Commit" how I add a brand-new wallet through the Claude Code plugin?**

No. In TRES Finance, a "Commit" is on-chain data collection, and the `tres-data-collection-commit` skill in the TRES Finance Plugin for Claude Code triggers it for wallets that have already been onboarded. A wallet therefore needs to be onboarded to TRES Finance first for this skill to apply to it. The skill's description says to use it when a user wants to do things such as collect data, pull balances or sync wallets.